**We run several Claude models in production, and Claude Fable 5 is now marked legacy, so I assume it's already shut off or about to be. Is there one place that tracks this for all models?**

Yes, the "Model deprecations" page in the Claude Platform documentation lists lifecycle status and retirement commitments for every Claude model, so it covers everything your team runs:

https://platform.claude.com/docs/en/about-claude/model-deprecations

Legacy doesn't mean retired for Claude Fable 5 (`claude-fable-5`). The model's status is Active (legacy), and it is still available. Released on June 9, 2026, it will be retired no sooner than June 9, 2027. Anthropic does suggest considering a move to Claude Fable 5.2, the current Fable model, and offers a migration guide describing what changes between the two.